Users of a market-research tool can click "stop" on a long agent run. The backend then force-kills the run's container, and the findings that the agent saved most recently are missing next time.

The tool uses a Claude Managed Agents self-hosted sandbox (beta) with a memory store, a set of files held by Anthropic and synced to the sandbox by the SDK's `EnvironmentWorker`. A killed worker runs no teardown, so unsynced edits never upload. To stop a per-session container early, send a signal that the entrypoint turns into cancellation instead. A cancelled worker skips the final sync but still uploads changed files.

The worker installs no signal handlers, so wire them up. In Python, with `task` running `handle_item()`:

```python
loop = asyncio.get_running_loop()
for signum in (signal.SIGINT, signal.SIGTERM):
    loop.add_signal_handler(signum, task.cancel)
```

Send SIGTERM, and allow at least 30 s before any hard kill.